An operations analyst at a career-coaching service wants one usage figure per calendar month for the company's Zoom Video SDK calls, and his script has to cope with months of different lengths.

The Zoom plugin's minutes-calculation guide (`anthropics/knowledge-work-plugins`) builds the range from the first day of the month to the last, finding the last day with `new Date(year, month, 0).getDate()`:

```javascript
const from = `${year}-${String(month).padStart(2, '0')}-01`;
const lastDay = new Date(year, month, 0).getDate();
const to = `${year}-${String(month).padStart(2, '0')}-${lastDay}`;

const response = await axios.get(
  'https://api.zoom.us/v2/videosdk/sessions',
  {
    params: { from, to, page_size: 300 },
    headers: { 'Authorization': `Bearer ${accessToken}` }
  }
);
const sessions = response.data.sessions;
```

That GET request lists the month's sessions using the params `from`, `to` and `page_size` 300. The guide then loops over the sessions, fetches each one's participants from `/v2/videosdk/sessions/{sessionId}/participants`, and adds up their participant-minutes, meaning the sum of each participant's time in session. The result reports the period, the session count, the rounded total and per-session details.